Before a colleague adds a brand-tracking plugin to Claude, an operations manager at a travel agency asks a practical question: will it go out and fetch answers from AI assistants by itself, and does it report usage anywhere? For AI Visibility - Automations.app, the Claude marketplace listing answers directly: "Instruction-only; no built-in network client, telemetry, or live integration." By the listing's account, then, the plugin consists of instructions. It has no component of its own for making network requests, no built-in telemetry, and no live connection to another service. The manager should therefore not expect this plugin of 14 skills to poll assistants in real time. Its baseline skill, `ai-visibility-baseline`, is described as working from sampled prompts and captured responses.